**Q: I've sat through setup interviews for other claude-for-legal plugins. I heard the legal-builder-hub one is shorter. True?**

Yes, it is meant to be brief. The `cold-start-interview` skill of the legal-builder-hub plugin, in Anthropic's anthropics/claude-for-legal repository, says of itself: "Unlike the other cold-starts, this one is short. Five questions, a recommendation, done." The skill describes the legal-builder-hub plugin as "the app store" and describes the interview as the onboarding recommendation engine. In that role it asks what you do, recommends a starter pack of community legal skills, and installs the ones that you pick.